# How to delete a developer's local Claude Code session data immediately

Claude Code has a retention sweep that deletes local data after the period set by `cleanupPeriodDays`. The sweep runs only when someone starts Claude Code, so the data stays on a computer where nobody launches it. When data must go before the sweep would delete it, the `claude purge` command removes most of it.

**What the purge deletes**

- Transcripts and auto memory in `~/.claude/projects/`
- Entries in the `tasks/`, `debug/`, and `file-history/` folders in `~/.claude/`
- Prompt history in `~/.claude/history.jsonl`
- Project entries in `~/.claude.json`

**Steps**

1. Sign in to the computer as the developer whose data you are removing.
2. Quit Claude Desktop completely.
3. Exit every Claude Code session running in a terminal or an editor. If a terminal session stays open, new prompts typed into it are saved after the purge.
4. Stop background sessions, then purge:

```bash
claude daemon stop --any
claude purge --all --yes
```

5. Repeat step 4 in each environment where the developer uses Claude Code, such as Windows and WSL.

Leave off `--yes` if you want to read the deletion plan and confirm it before anything is removed.

**Version requirement.** `claude purge` needs Claude Code v2.1.288 or later. On v2.1.126 through v2.1.287, the second command has a different name:

```bash
claude daemon stop --any
claude project purge --all --yes
```

The purge is not a full cleanup. Background session folders, the Claude Desktop data folder, Cowork data, and pasted text can still hold session content afterward and need separate checks.